A tech lead named Oksana is tired of explaining to each new hire why Claude Code, launched from `packages/api/`, needs access to the shared code and the frontend. She wants the answer stored in configuration rather than typed at every launch.

Claude Code's `additionalDirectories` setting does this. It gives Claude access to directories outside the working directory, and it lives under the `permissions` key of `.claude/settings.json`. Oksana writes this in `packages/api/.claude/settings.json`:

```json
{
  "permissions": {
    "additionalDirectories": [
      "../shared",
      "../web"
    ]
  }
}
```

From then on, a session working from `packages/api/` can both read and edit files in `packages/shared/` and `packages/web/`. The grant covers file access: the CLAUDE.md and `.claude/rules/` files in those two directories do not load when the directories are added through this setting.